500 MB is the largest that one file can be, and 1 TB is the most that one organization can store in total. These are the storage limits of the Files API on Claude Platform. A developer planning to upload a 600 MB dataset exceeds the per-file maximum, even if the organization has used very little of its 1 TB allowance.